**Timeline of a sourcing event under the supplier-bid contract**

In the claude-for-manufacturing plugin, the supplier-bid contract ties its two records, the supplier bid and the selection record, to numbered steps of the `supplier-quote-request` skill. It applies to chain 5 and to any sourcing event begun by a quote.

**Step 8, the candidate list.** Each supplier's `approval_status` originates here, as `approved`, `approved_single_source` or `not_confirmed_approved`. The value carries onto the bid record, and a good bid never upgrades it.

**Step 11, ingest.** A returned bid becomes a supplier bid record with required provenance fields. `received_via` says whether it came as `email`, `pdf`, `spreadsheet` or `pasted`. `source_ref` points to the file name and page, the sheet and row, or the email subject and date. `received_at` is read from the email header or the file; when nothing dates the bid, it is null and the reason is given. `ingested_at` marks when the record was written. The supplier is identified in `supplier_id` by its vendor record ID, or as `unlisted` with the name as the supplier wrote it.

**If a supplier restates.** The record's key, `bid_ref`, follows the pattern `<event_ref>/<supplier_id>/<n>`, where `event_ref` names the sourcing event. A restatement increments `n`, and its optional `supersedes` field holds the `bid_ref` it replaces.

**Step 12, comparison.** The same skill now acts as consumer and reads the bid records.

**Step 13, decision.** When the buyer says which bid they chose, the skill writes the event's one selection record. The choice belongs to the buyer, and a recommendation cannot stand in for it.

**Cost buildup.** The `quote-build` skill consumes the awarded bid and enters it as a sourced outside-processing line.